**Is the list of blocking data settings exactly three long?**

*Q: I'm building a pre-check for several client organizations before we request sign-up from their connectors. I plan to test for zero data retention, HIPAA readiness, and a customer-managed encryption key, and pass everyone else. Is that airtight?*

Those three are correct, but don't treat the list as closed. Zero data retention, HIPAA readiness, and a customer-managed encryption key are examples of data settings that stop a Claude Console organization from submitting connectors in the Console. An organization without any of them hasn't been proven clear by that check alone.

For any client organization that has such a setting, the route is to contact Anthropic support. Sign-up from your connector, the **Continue with Claude** dialog box that Claude shows to people who add a connector, is also a beta feature, so its behavior can change.